`claims` is the subagent that the support-desk example plan in Anthropic's single-agent-loop-kit repository left as it was, with the verdict `keep`. In the sample scenario it is run by Harbor Mutual, an outside insurer, and the contract requires the claim transcript to be the customer's own conversation with that insurer's agent. The plan, from an audit dated 2026-10-08, cited `subagents.py:62-65` as evidence and stated that the handoff to the claims agent stays.